Turning off Anthropic Human Review, the review of safety findings by Anthropic staff, doesn't mean that Anthropic stores nothing. Two kinds of data are still kept. One is the data of every agent session, with its prompts and responses, which Enterprise Frontier Safeguards does not cover; it comes from Claude Managed Agents. The other is stored regardless of the review setting, even in Enterprise Frontier Safeguards workspaces: batches sent through the Batch API.